Claude Haiku 5.5, with the model ID `claude-haiku-5-5`, was added to Claude Code in version 2.1.293. With that release it became the default Haiku model on the Anthropic API. The Claude Code changelog lists it with a 1M context and a price of $0.10/$0.50 per Mtok (million tokens). Prompts over 100K are priced higher, at $0.50/$2.50.